# Case study: the agent edit that never reached the schedule

A developer keeps a morning inventory agent on a scheduled deployment, the Claude Managed Agents feature (beta) that starts sessions on a cron schedule. She updates the agent, `agent_01ghi789`, yet the next morning's session behaves as before.

Nothing is broken. A deployment runs one version of its agent and holds on to it when the agent changes. To adopt the latest version, she must update the deployment and send the same agent ID again in `agent` (`Agent` in C# and Go). Wanting a trial before the schedule fires, she writes this with the Python SDK:

```python
client.beta.deployments.pause(deployment.id)
client.beta.deployments.update(deployment.id, agent="agent_01ghi789")
run = client.beta.deployments.run(deployment.id)
```

The `run` endpoint works on a paused deployment. It creates a session immediately and logs a deployment run marked `trigger_context.type: "manual"`.

She reviews the result two days later and calls `client.beta.deployments.unpause(deployment.id)`. That clears `paused_reason`, and the agent next fires at the following scheduled occurrence. The morning triggers that passed during the pause are never made up.

The same update sits in the middle of the procedure for leaving an archived subagent or a retiring or retired model:

1. Change the agent: remove or replace the archived subagent, or make the agent changes that a model retirement calls for.
2. Update the deployment with the same agent ID, so it moves to the latest version.
3. Unpause the deployment if it is paused.

Skipping the second step leaves the deployment on the old version, which still has the problem.